**No news isn't good news for your bucket**

Rafael's handover note for a cookware shop's product-advice bot says, "If our storage breaks, we'll get notified." The engineer inheriting the bot should rewrite that line.

The storage is a customer-owned bucket for Enterprise Frontier Safeguards (EFS, in beta), holding the workspace's Sealed Safety Data in the shop's cloud account. Neither an email nor the bucket's status can be relied on to warn of a failure. The way to notice one is to watch for new objects under `slab/`, where Sealed Safety Data arrives.

The corrected note lists two actions for when objects stop appearing. Tell the Anthropic account team as soon as you can, and restore the bucket as soon as you can, because data from failed writes can be lost.